`DlpWebhookRelayError`, `DlpWebhookBlockedError` and `DlpWebhookTransportError` never count toward the circuit breaker that stops enforcement in Claude Enterprise Inference hooks. The first (`relay_error`) is a failure inside Anthropic's systems, usually without your AI security server being contacted. The second (`webhook_error`) means nothing was sent because the endpoint URL can't be parsed or isn't `https://` on port 443. The third (`webhook_error`) covers a failed or dropped connection: a hostname that doesn't resolve or resolves to a private address, a refused or reset connection, a failed TLS handshake, or a network problem on Anthropic's side.